Ines, a freelance developer, has cloned the email-agent demo from anthropics/claude-agent-sdk-demos, a set of Claude Agent SDK demos. She wants her own code to run on incoming mail for a bookkeeping client but does not know what function to write.

She needs a listener, a TypeScript file that responds to email events. A listener exports an async function named `handler` that receives the email and a `ListenerContext`. The example to follow is the Finance Email Labeler at `agent/custom_scripts/listeners/finance-email-labeler.ts`.

```typescript
export async function handler(email: Email, context: ListenerContext) {
  const hasFinanceKeywords = checkKeywords(email);
  if (hasFinanceKeywords) {
    await context.addLabel(email.messageId, "Finance");
  }
}
```

That example reads the fields `email.messageId`, `email.from`, `email.subject` and `email.body`. It passes `email.messageId` to operations such as `addLabel`, and it uses the other three to build a prompt in its AI-powered option, which is marked "when callAgent is implemented".